**What else changes when all I do is swap the model ID for one Claude Managed Agents session? I expected the agent's other model settings to follow along.**

They don't carry over. In Claude Managed Agents (beta), a `model` value in `agent_with_overrides` replaces the agent's entire `model` object, and two settings are lost with it unless you repeat them.

The first is `effort`: when the override lacks it, the session runs at the default effort level of the model named in the override. The second is `inference_geo`, the pin on the geography that serves model requests: when the override lacks it, the agent's pin is cleared for that session, which then follows the workspace's `default_inference_geo`. To keep either setting, write it again inside the override's `model` object beside the new `id`.